"Add to memory" is the button that submits a memory import in Claude. In the new memory experience, after the text exported from a previous AI provider is pasted into the import text box and the button is clicked, Claude extracts key information and stores it as individual memory entries. Those entries can be reviewed in the memory panel, and the updated memory shows up shortly after the import completes. Because imports are experimental and in active development, Claude may not always successfully incorporate them.